clangd-lsp is a plugin for Claude Code that provides clangd, a language server for C and C++. Its folder is `plugins/clangd-lsp` in Anthropic's GitHub repository `anthropics/claude-plugins-official`, which also hosts the `claude-plugins-official` marketplace for Claude Code. The plugin's README names three things that it supplies: code intelligence, diagnostics and formatting. Its location under `/plugins` places it among the internal plugins that Anthropic develops and maintains.